Typing from memory, a developer at a board game publisher adds three GitHub repositories so Claude can help with the rules-reference app. The Claude Tag API (beta, Claude Enterprise organizations only) responds with `400` and `repository_not_available`. At least one added entry names nothing that Claude's GitHub App reaches in a GitHub organization connected in claude.ai.

Guessing at the culprit is unnecessary, because the response lists each such entry in `error.details.repositories`. In Python, with the parsed JSON response in `body`:

```python
details = body["error"]["details"]
if details["error_code"] == "repository_not_available":
    print(details["repositories"])
```

The developer checks each listed entry against two things: the GitHub connection in claude.ai and the installation of Claude's GitHub App.